A business owner asking "how's my pipeline?" could be after a status check, meaning deal stages and total value, or could want a ranked list of people to call today. Answering with full scoring and a 12-lead ranked list risks delivering the wrong thing. To prevent that, the lead-triage skill in Anthropic's Small Business plugin instructs Claude to hold off on scoring and ask the owner to choose between a quick pipeline overview and a prioritized call list.